"AI Fluency, for your world" is the Claude Academy group that holds nine audience-specific courses. By lesson count, they are For builders (9), For creative work (8), For educators (4), For pK–12 educators (10), For pK–12 Train the Trainer (4), For facilitators (7), For nonprofits (9), For small businesses (8) and For students (5). Eight of the nine list 1 quiz. The exception is For pK–12 Train the Trainer, which lists no quiz.